**Q: Quickest shell one-liner to see RBAC groups via the Claude API? And where does the key go?**

Use curl against the List RBAC Groups endpoint, `GET /v1/organizations/rbac_groups`, with the API key sent as a Bearer token in the `Authorization` header:

```bash
curl https://api.anthropic.com/v1/organizations/rbac_groups \
    -H 'anthropic-version: 2026-10-21' \
    -H "Authorization: Bearer $ANTHROPIC_API_KEY"
```

The key is read from the `ANTHROPIC_API_KEY` environment variable, and the double quotes around that header let the shell expand it. With no query parameters, the call uses the default page size of 20 groups. It applies to Claude Enterprise organizations only, as the RBAC (role-based access control) Groups API isn't available to others.